**A cleanup job removed the folder, and the automated run went ahead**

Ingrid administers a shared build server where a weekly task prunes old directories. It removed a git worktree, a separate working directory, that one scripted Claude Code session had been using. She expected the next `claude -p` resume to fail, yet it completed, leaving this on stderr:

```text
Notice: the worktree <path> for this session no longer exists...
```

That is the expected behavior. In non-interactive `-p` runs and the Agent SDK, a removed worktree produces this notice, or a variant reading `was partly removed...`. Claude Code prints it and continues the session without isolation, as an interactive resume does when the directory is gone. A `Notice:` prefix means the run proceeds, while an `Error:` prefix means the resume was refused.

If Ingrid wants an alert when a job loses its isolated checkout, she watches stderr for `Notice:`, since the session won't stop for this case.